**What Claude Code remembers after a switch from terminal to Desktop**

Someone who moves from the Claude Code CLI to the Code tab in Claude Desktop doesn't have to rebuild project memory. Two things carry it over. One is the set of CLAUDE.md files, which both interfaces share. The other is auto memory, whose notes are by default available in the CLI and in Desktop for the same repository or folder on that computer. On Windows, a note written during a WSL session usually isn't available outside WSL, because the two sets of notes usually remain apart.